**Saving work before asking for a last review**

Work that a coding agent has not yet written out is lost if the session ends while a stronger model is being consulted, and such a consultation is not instant. Files on disk, saved results and committed changes survive. For that reason the executor, the Claude model doing the task, is told to persist its output first and request the completion check second. The instruction is part of the timing prompt Anthropic suggests for coding with the advisor tool, a Claude API beta under the header `advisor-tool-2026-03-01`.